A platform engineer counted installs of her company's code-review plugin and got a total higher than the number of engineers. Some people appeared twice at the moment they first installed it.

That is expected in the Claude Compliance API feed (`GET /v1/compliance/activities`). The `claude_plugin_downloaded` activity has an optional `reason` field explaining why the download was recorded. It is `user_action` when the member explicitly installs, updates or downloads the plugin. It is `first_delivery` when a fetch creates the member's install record for the plugin, whether through a background sync of a plugin distributed to them or their own first install. The remaining value is `unspecified`, and the field can also be null. A member's own first install produces both records, one `user_action` and one `first_delivery`, which explains the duplicates. Grouping by `reason` lets her separate deliberate downloads from first deliveries instead of adding them together.